**Cropped my image for Claude, now every point lands near the top-left**

*I cut out a map legend to get sharper positions. Plotted on the full map, they're nowhere near the legend.*

Claude saw only the crop, so its `(0, 0)` is the crop's top-left corner. Offset the returned values by the crop's origin. This Python example assumes a crop small enough that Claude didn't resize it:

```python
crop_x, crop_y = 2200, 1400   # crop origin in the full image
x, y = 85, 40                 # returned by Claude
full_x, full_y = x + crop_x, y + crop_y  # 2285, 1440
```

Cropping was a sound choice, because small elements lose precision when an image is downscaled. The other remedy is a high-resolution-tier model, which allows 2,576 px edges and 4,784 visual tokens.